Findings for an agent flagged by risk detection in Claude Managed Agents can be opened in two ways. From the email, click **Review flagged agent**. From the **Risk detection** page, select the risk. Both routes lead to the agent's findings, which are grouped by session. Opening them is the first step of an investigation.